**I need a presentation for Monday and a write-up my colleagues can mark up. Which Claude features cover those?**

Claude Slides handles the presentation and Claude Docs handles the write-up. Both are artifacts, meaning work products made in the conversation and opened beside the chat. A Claude Slides deck can be presented inside Claude, downloaded as a PowerPoint or PDF file, or exported to Google Slides. A Claude Docs document is one that your team reads, comments on and edits in place with Claude. You can edit either one directly or ask Claude to change it. On an Enterprise plan, an organization Owner chooses which artifact kinds are on.